Ten minutes ago Fatima, a help desk technician, added a new contractor to the developers group in Microsoft Entra. The contractor still doesn't appear in the company's Claude Enterprise organization, and Fatima is about to remove and re-add him.

Nothing is necessarily broken. With SCIM, the directory sync that provisions Claude Enterprise users from an identity provider, Microsoft Entra changes sync about every 40 minutes, so the next cycle may simply not have run. To avoid the wait after group changes, she can trigger an on-demand sync: go to Organization settings → Organization and access, find Directory sync (SCIM), and click "Sync." This may be slow if it triggers a big sync. The organization also needs a free seat, since users without an available seat are set to "Unassigned" status.